**So teachers still see the AI's feedback before students do in Pratham's Anytime Testing Machine?**

They do. A core design principle of the Anytime Testing Machine, Pratham's Claude-powered practice assessment system, is that teachers review AI-generated feedback, and can refine it, before it reaches students. The principle reflects Pratham's belief that a teacher's role becomes more important, not less, when AI enters the classroom.

Teachers reported that automated grading frees them to concentrate on targeted instruction instead of administrative work. Sravana Chandra, Pratham's AI Lead, noted: "Teachers feel empowered because they remain the final evaluators who validate AI feedback before it reaches the student."